**Canceled or killed: comparing two ways a self-hosted worker can end**

In Claude Managed Agents (beta), a self-hosted worker is a process on your infrastructure that claims sessions and runs their tool calls. When a session has a memory store attached, the worker keeps a directory for that store under `/mnt/memory/` and syncs it. How the process ends decides what happens to that directory.

| | Canceled mid-session | Killed |
| --- | --- | --- |
| Teardown | The worker shuts the session down, then exits | None runs |
| New and changed memory files | Uploaded | Lost if not yet synced |
| Store directory | Removed | Left on disk |

Cancellation has one gap. The closing upload carries no deletions, so a memory that the agent deleted survives in the store unless a sync earlier in the session already removed it.

A kill leaves work for whoever runs the host. On a long-lived machine, remove the abandoned directory before another session attaches the same store. A sandbox that handles one session and is then thrown away needs nothing.

A directory that nobody removed shows up later in the worker log as `something already exists at the memory store's path`. That line does not prove a kill, because it also appears when another session on the same filesystem is using the path. First find out whether some worker is still running a session there. If so, leave the directory alone, because that worker deletes it when it finishes with the session. Otherwise, delete the directory that the log line names, and accept that its unsynced edits are gone. Two sessions that share a store can run together only if you isolate them from each other.